Installable plugins and npm or PyPI artifacts are different things in the anthropics/healthcare repository. The healthcare plugin is the first kind and is installed with these commands:

```bash
/plugin marketplace add anthropics/healthcare
/plugin install healthcare@healthcare
```

Customer-hosted MCP (Model Context Protocol) servers are the second kind: they are npm or PyPI packages and cannot be installed as plugins. Their designated home is the top-level `servers/` directory, which its README describes as holding nothing so far.